# Briefing: The Instrument Mappings in the instrument-data-to-allotrope Skill

**Subject.** The field classification guide of the instrument-data-to-allotrope skill, found in the Bio-Research plugin of the `anthropics/knowledge-work-plugins` repository, contains tables that pair instrument column names with field names of the Allotrope Simple Model (ASM).

**Provenance and caveat.** The guide says that its tables are derived from the Benchling allotropy library, hosted on GitHub as Benchling-Open-Source/allotropy. It does not present them as final: for authoritative mappings, it directs readers to the parser source code for their particular instrument. The Vi-CELL BLU table cites its file, `allotropy/parsers/beckman_vi_cell_blu/vi_cell_blu_structure.py`.

**NanoDrop spectrophotometer.** Five rows cover this instrument.

| Instrument field | ASM field |
|---|---|
| Sample Name | `sample_identifier` |
| A260, A280 | `absorbance` (with wavelength) |
| Concentration | `mass_concentration` |
| 260/280 ratio | `a260_a280_ratio` |
| Pathlength | `pathlength` |

Both absorbance readings share one field name and are accompanied by their wavelength.

**Vi-CELL BLU cell counter, size and shape.** Several ASM names differ from the instrument's wording. What the counter calls Average diameter (μm) is `average_total_cell_diameter`, and its Average circularity is `average_total_cell_circularity`. "Viable" becomes "live" in one case: Average viable diameter (μm) is `average_live_cell_diameter`.

**Vi-CELL BLU, processing settings.** The guide tags three further columns as data-processing fields, meaning parameters of the processing method. Cell type is `cell_type_processing_method`, Dilution is `cell_density_dilution_factor`, and Min/Max Diameter is written in the table as `minimum/maximum_cell_diameter_setting`.